Tripwire tests, which compare a hand-written list with the generated type it came from, are described as a stopgap in the `CLAUDE.md` guide of anthropic-sdk-python. The stated goal is for the generator to emit anything that depends on generated output, so that a spec change updates it directly. Each tripwire goes away once the generator produces the code it guards. Until then, contributors are told to write them.